**`sub` and the one-app rule**

`sub` is the identifier that an OAuth app in the Claude Console gives a person who signs in with Claude, a beta feature. Each app gives the same person a different `sub`. If a developer's product uses one app and its connector uses another, one person can end up with two accounts. For that reason, a single OAuth app should serve both the product and the connector.